`disableAllHooks`, set to `true` in Claude Code managed settings, is the widest control over mods, the plugins that run code inside Claude Code. It stops the mods in every installed plugin, including your organization's own, and turns off every hook in settings files. As a result, a `PreToolUse` hook in your managed settings no longer blocks anything. Custom status lines and `/goal` stop working too. Mods built into Claude Code, such as `AGENTS.md` support, aren't affected.